**One brand system for every team**

Design teams can end up policing the brand after other departments have already produced their material. That changes when marketing, product, sales and support all generate with Claude from identical tokens, type scale, voice rules and refusal list. In Claude Cowork those rules live in a skill, a reusable command, and the way to put it in every team's hands is to share the /on-brand skill workspace-wide.